**Q: I'm new to Claude Code. I found `~/.claude.json` in my home folder and added some permissions and a hook there so they'd apply everywhere. Nothing changed. Isn't that the global config?**

It is a different file from the one you need. `~/.claude.json` holds Claude Code's app state and UI toggles, and permissions or hooks that you add to it are ignored. The keys `permissions`, `hooks`, and `env` belong in `~/.claude/settings.json`, which lives inside the `~/.claude` directory.

Take your additions out of `~/.claude.json` and put them in `~/.claude/settings.json`. To check the result, run `/permissions` to see the allow and deny rules currently in effect, and `/hooks` to see the active hook configurations.